The Fellow.ai listing in the Claude marketplace has a "Tools" heading with five entries under it. In the order shown, they are:

- `get_action_items`
- `get_meeting_participants`
- `get_meeting_summary`
- `get_meeting_transcript`
- `search_meetings`

Four of the five names begin with `get_`, and the remaining one, `search_meetings`, begins with `search_`. Fellow.ai is described on the same page as connecting Claude to a user's meeting ecosystem.